Sending an `SDKUserMessage` with `isSynthetic: true` through the TypeScript Agent SDK marks the message as something the user didn't write. On Claude Code v2.1.223 or later, the provenance kind that covers messages marked this way is `unclassified`, one of the `kind` values in `SDKMessageOrigin`. The application doesn't set this kind itself; it leaves `origin` unset on the synthetic message.